Dalia, a help desk lead at a university press, assumes her pilot group needs loaner laptops. The editors must keep working in Claude Enterprise while they test the new setup that runs through the press's cloud account, and she worries that one will overwrite the other.

Loaners aren't needed. Claude Enterprise and Claude Desktop on 3P (Claude Desktop on a third-party inference provider) can run side by side during a migration. Claude Desktop on 3P keeps its application data in a separate directory, so the two can coexist on one computer.

The separation isn't total. The two share a few folders, such as `~/Claude/` and `~/.claude/`. Dalia deploys Claude Desktop on 3P to the editors' existing machines and tells her support staff that those folders are common to both setups, so they shouldn't treat either folder as belonging only to the old one.